A retailer's operations team lets Claude act through connected tools. Their screening service sees prompts, but the developer notices it is never asked about an action before that action runs.

In Inference hooks, the Claude Enterprise feature that asks an organization's AI security server (its HTTPS verdict service) to allow or deny activity, this is the job of the `tool_call` event. It fires when Claude's response contains tool calls, before any of them runs. Two settings must both be on: **Validate tool calls** and **Check prompts and tool calls**. The second is on by default, so the first is the one to look at when prompts arrive and tool calls don't.

The server gives one verdict per response, and that verdict covers all the tool calls in it. If a response holds three tool calls, the handler evaluates them together and returns a single allow or deny.